The final answer of the model × effort cost walk is the incumbent, the current passing combination of Claude model tier and effort level, whose cost is written c*. It earns that status only when two conditions hold together. First, no unprobed cell on the grid projects below c*. Second, the extension trigger is quiet, meaning the rule for probing the above-grid tier at low effort has not fired. If either condition is unmet, the eval-driven search keeps going.